# How to work through sandbox warnings in `claude doctor`

Claude Code reports sandbox warnings in `claude doctor` and `/status`. This procedure handles two of them.

## Ignored network entries

A warning that names `sandbox.network.allowedDomains` and `allowManagedDomainsOnly` means managed settings have locked the domain list. Only managed allowed domains and WebFetch domain rules are honored, so `allowedDomains` entries in the named file do nothing for you.

1. See which file the warning names.
2. To clear the warning, remove the entries from that file.
3. If it is shared, like a project's `.claude/settings.json`, you can instead keep them for teammates without the lock and accept the warning.

Ignored `allowRead` entries clear the same way.

## Leftover mask files

`Sandbox mask files left behind at write-deny paths` lists 0-byte read-only placeholders at paths the sandbox denies writes to, for example `.claude/settings.local.json`. It appears on Linux and WSL2 with sandboxing enabled and filesystem isolation on. Before v2.1.309 it read `Stale sandbox mask files left by a killed session`. Before v2.1.257, `claude doctor` reported nothing, although killed sessions left the same files.

1. Quit each session able to write there, whether it runs in the project, in one of its worktrees, or with the project added as a working directory. Background sessions count, as does any session where `/status` displayed the warning.
2. Wait for commands those sessions left running. A sandbox still using a placeholder depends on it for write protection.
3. Delete each listed file, confirming if `rm` asks about write protection:

   ```bash
   rm /home/you/project/.claude/settings.local.json
   ```

4. Run `claude doctor` again in the folder where the warning appeared. Only three files are named at a time and the rest are counted, so repeat as needed.